**No advisor in `tools` anymore, so can the beta header go too?**

*For the final summary request I leave out Claude's advisor tool. Older messages still hold its results. Removing the header seems logical.*

Keep it. The Messages API needs `advisor-tool-2026-03-01` to accept `advisor_tool_result` blocks in the history, even when the tool is gone from `tools`.

Leaving the tool out is allowed: the API retains the historical blocks, and the model cannot call the advisor in that request. The other condition is that no advisor call is still pending.

The advisor tool is in beta, and its header covers advisor result blocks only, not thinking blocks. Removing the tool is an edit to `tools`, which invalidates thinking blocks already in the history, so such a conversation can still get a 400 error.